**Briefing: the Claude for Nonprofits plugin**

**What was announced.** An entry in the Claude changelog on claude.com, headlined "Claude for Nonprofits adds a plugin for fundraising, marketing, and hiring," introduced a new plugin for nonprofit organizations that use Claude. The changelog files the entry under the Plugins feature and the Marketing department, and it lists Team and Enterprise as the account types concerned.

**What the plugin is.** The Claude for Nonprofits plugin is a collection of skills and connectors for Claude. About 30 nonprofits took part in building it.

**What work it covers.** Fundraising support runs from finding funders through proposals and reports. Beyond fundraising, the plugin takes on work in three other areas:

- marketing
- hiring
- board support

The headline names only fundraising, marketing, and hiring. Board support appears in the body of the announcement, so a reader who stops at the title would miss one of the areas that the plugin handles.

**Who receives it and what it costs.** Nonprofits on Claude's Team and Enterprise plans get the plugin through automatic installation. It comes at no additional cost to those organizations. Both terms, the automatic installation and the absence of an added charge, are stated for nonprofits on those two plans.